Cache reads in Claude prompt caching, the charge for reusing a prefix that is already stored, carry a model-specific price that never exceeds a tenth of the input price. Claude Haiku 5.5 pays 0.1x. Claude Opus 5.5 and Claude Sonnet 5.5 pay 0.05x. Claude Fable 5.1 and Claude Fable 5.2 pay 0.025x. On the four Opus, Sonnet and Fable models named here, sending extra requests that keep the 5-minute cache warm can cost less than buying the 1-hour duration.